### One bucket for our customer org and our internal org?

*We were told to keep customer traffic and internal Claude use in separate organizations. To keep the cloud setup simple, my plan was to point both at the same storage bucket. Any catch?*

That plan won't work. When you set up an Enterprise Frontier Safeguards (EFS) workspace on Claude Platform and attach your bucket, no other Anthropic organization can use that bucket for customer-owned storage. The rule applies to any other organization, so your company's own internal organization is shut out as well.

Keeping customer traffic in one organization and internal use in another is right, since separate workspaces in a single organization aren't enough. If the internal organization also needs customer-owned storage, ask your cloud team for a different bucket for it.